`/income-statement`, `/variance-analysis` and `/sox-testing` are three commands in the Finance plugin for Claude. `/income-statement` generates income statements with period-over-period comparison. `/variance-analysis` decomposes variances into their drivers with waterfall analysis. `/sox-testing` creates testing workpapers for SOX (Sarbanes-Oxley) compliance. The plugin's listing says qualified financial professionals should review all outputs before they are used in reporting or filings.